**Glossary: asynchronous terms in the Anthropic Java SDK**

**Asynchronous client.** An instance of `com.anthropic.client.AnthropicClientAsync`, built through `com.anthropic.client.okhttp.AnthropicOkHttpClientAsync`. Its options match those of the default synchronous client. What changes is the return type: most methods hand back a `CompletableFuture`.

**Callback.** Code chained onto a call's future with a method such as `thenApply`, to run once the Claude API call completes.

**Completion executor.** The executor, present in each client, that starts async requests and processes their responses. It has a third job: when a call completes, it runs the callbacks that were already chained onto the future.

**Late callback.** A callback added to a future that has finished. The completion executor does not run it. The thread that adds the callback runs it.

**`Async`-suffixed method.** A future method such as `thenApplyAsync`. Methods named this way do not use the completion executor.

**Async stream.** A response delivered in chunks to a handler, each chunk processed as it arrives:

```java
client.async().messages().createStreaming(params).subscribe(chunk -> {
    System.out.println(chunk);
});
```

Here `client` is a synchronous `AnthropicClient` and `params` is a `MessageCreateParams`.

**`streamHandlerExecutor`.** The separate executor on which handlers for async streams run. A stream holds one of its threads until the stream ends.

**Bounded executor.** An executor with a limit on its threads. Passing the same one to both `completionExecutor` (the builder method for a custom completion executor) and `streamHandlerExecutor` is unsafe. A handful of open streams could occupy every thread, and all other async calls would be delayed.